The `examples/` directory of plugin-dev's mcp-integration skill holds three working configurations for Model Context Protocol (MCP) servers in Claude Code plugins. `stdio-server.json` configures a local stdio MCP server. `sse-server.json` configures a hosted SSE (Server-Sent Events) server with OAuth. `http-server.json` configures a REST API with token auth. The plugin-dev plugin is published in anthropics/claude-plugins-official.